The `cold-start-interview` skill of Anthropic's privacy-legal plugin asks the user for one sample privacy impact assessment (PIA) and is specific about which kind: "Not a perfect one — a *representative* one." The stated reason is that Claude will use it to learn the team's structure, its tone, how deep the analysis goes and what the team skips. The request is part of the seed documents step in the claude-for-legal repository's version of the interview.